A developer testing a Claude-powered recipe app fills in a "correct answer" column for every test case. That works for "how many grams in a cup of flour," but it stalls on "rewrite this recipe for a beginner," where no single right answer exists.

In an eval (a set of inputs, a way to run the app on each, and a way to grade each output), most cases carry an `expected` field beside the input. It isn't always a ground-truth answer. Its contents depend on the grader:

- For a programmatic check, it holds the literal target.
- For pairwise comparison, where a judge model picks the better of two outputs, it holds the baseline response.
- For a pointwise rubric, where a judge scores one output, it might hold that case's rubric text.

The developer should choose the grader first and let the shape of `expected` follow from it.